# Repeated `SubagentStart` runs and injected context

A Claude Code `SubagentStart` hook can run again for the same subagent, for instance when Claude resumes it. On such a run, the returned `additionalContext` string is injected only when the subagent's context doesn't already hold the copy from an earlier run. Once auto-compaction discards that earlier copy, Claude Code injects the context returned by the next run.